A museum's visitor guide has a dozen custom tools, and only two of them were meant to supply links for it to open. Hiroshi, the freelancer who maintains the guide, needs to see which tools were actually picked.

Because the guide is a Managed Agents agent on Amazon Bedrock, he reads it with `anthropic_beta_bedrock_agent`, a data source in the Anthropic Terraform provider (public beta). The read-only list at `tools.agent_toolset_20260401.configs.web_fetch.url_sources.client_tool_results.only.tools` holds the tools whose results contribute URLs that the web_fetch tool may fetch.

An `only.tools` list carries at least 1 and at most 128 entries, and each entry has a different name. When the curator asks whether emptying the list would shut off links from custom tools altogether, Hiroshi says no: an empty list is rejected, and "none" is used to allow no tool's results.